Moving a welcome-email job from Python into the Ruby app of a coworking-space network looked like a two-character edit. The new version greeted only the first few people in the company's Anthropic organization.

The call does carry over almost unchanged. Both SDKs reach the Admin API, which manages organization members on Claude Platform, through `client.beta.organization.users.list(...)`. Python writes the argument as `limit=10` and Ruby as `limit: 10`. What differs is the handling of later pages. Python returns an iterator that fetches more pages by itself, treating the limit as a page size:

```python
for user in client.beta.organization.users.list(limit=10):
    print(user.email)
```

The Ruby port had read `.data`, which holds a single page. Ruby's way to cross page boundaries is `.auto_paging_each`:

```ruby
client.beta.organization.users.list(limit: 10).auto_paging_each do |user|
  # handle each member
end
```

Both accessors are in SDK releases from August 26, 2026 on.